A local newspaper's research tool answers questions about years of city council records. On Claude Opus 4.5 it loads them in batches, and it pulls document paths out of tool calls by slicing raw strings.

Claude Opus 5.6 changes both parts for code coming from Claude Opus 4.5 or 4.1. The context window grows from 200k to 1M tokens with no beta header, so many more records fit in one request.

The string slicing should go. Claude Opus 5.6 might escape Unicode characters or forward slashes differently, so read each tool call's `input` (`Input` in C# and Go) with a standard JSON parser. This Python check shows two spellings that parse to one value:

```python
import json

a = json.loads(r'{"path": "minutes\/caf\u00e9.pdf"}')
b = json.loads('{"path": "minutes/café.pdf"}')
assert a == b
```